Five values of the `What failed:` line share one fix on Claude Desktop's card "Claude's SSH sign-in helper isn't working on this computer":

- `its test run failed`
- `its test run timed out`
- `its test run sent no answer`
- `its test run could not be started`
- `it failed while starting up` (Windows)

The helper shows the OpenSSH client's prompts, and the line is under **View details**. Have the user try again, then quit and reopen Claude Desktop if the card returns. If neither helps, reinstall the app on macOS or Linux, or update it on Windows, where an uninstall or reset can delete data.